**I assumed `repo` takes normal glob patterns, so I put `acme-corp/tools-*` in `strictKnownMarketplaces`. Claude Code won't let anyone add those marketplaces. Why?**

The `repo` field of a `github` entry isn't a general glob. Claude Code accepts a wildcard in one place only: as the entire repository name, as in `acme-corp/*`. This form is called an owner wildcard and works in `strictKnownMarketplaces` and `blockedMarketplaces` on v2.1.223 or later.

A partial name such as `acme-corp/tools-*` is invalid, and so are a bare `*` and a wildcard in the owner position such as `*/plugins`. Claude Code ignores those entries, which means they match no repository at all. Either allow the whole owner with `acme-corp/*`, or give each `tools-` repository its own entry in the allowlist.